Once a user has put names to the external addresses exported from an entity's transactions, those names need to get back into TRES Finance. The labeled contacts file is read, and its address-to-name mappings are loaded into the TRES address book. In the TRES Finance plugin for Claude Code, this is the seventh step of the `tres-onboarding` flow, and the sub-skill responsible for it is `tres-import-contacts`.